**Open Verification Portal** is the fallback on the Claude Console's Programs page (platform.claude.com/settings/programs) for accepting the terms of Enterprise Frontier Safeguards, in beta on Claude Models on Google Cloud (Anthropic managed). Look first for **Accept terms** on the **Enterprise Frontier Safeguards** card of that page. When the button isn't there, click **Open Verification Portal** and then **Accept terms** inside the portal. The portal can ask you to confirm the program requirements before you accept.